**Q: My search in the Claude Cookbook's `VectorDB` sometimes returns fewer results than I asked for. Bug?**

That's expected, because `k` is a maximum. In the Claude Cookbook's retrieval augmented generation (RAG) guide, published July 2, 2024, the Python method has this signature:

```python
def search(self, query, k=5, similarity_threshold=0.75):
```

It embeds the query with Voyage AI's `voyage-2` model, then scores and orders every chunk from highest to lowest:

```python
similarities = np.dot(self.embeddings, query_embedding)
top_indices = np.argsort(similarities)[::-1]
```

Only chunks scoring at or above `similarity_threshold` are kept, up to `k` of them. If just two reach the default 0.75, you get two. Each result is a dictionary with `"metadata"` and `"similarity"` keys. Searching an empty database is different: that raises a `ValueError` saying no data is loaded.